**One of our members signs in with a `gmail.com` address. Is there a setting that captures their account-level events in the Compliance API?**

Capturing them depends on domain verification, and that route is closed here. The Compliance API Activity Feed records account-level activities, meaning those that belong to a member's account and carry a `null` `organization_id`, only for members whose email domain your parent organization has verified. A domain like `gmail.com` is one you cannot verify, so the feed doesn't record these activities for that member. That covers events such as `magic_link_login_succeeded`, `account_deleted`, and the trusted-device and step-up types. Records for such members from before about 17:00 UTC on November 13, 2026 may still be present, because the feed could record them until then.